The Padlet connector for Claude runs every action against the Padlet account of the authenticated user, according to its Claude marketplace listing. The listing also says the connector respects Padlet's permission model. As a result, it can only see and change what the signed-in user could see and change in Padlet itself.